Priya maintains a small booking app and has started letting Claude handle routine coding work. Her worry is testing: she doesn't want an assistant inventing tests she never agreed to, or loosening assertions just to turn a build green.

Kane CLI Agent Tests, a plugin in the Claude marketplace at claude.com/marketplace/plugins/kane-cli-agent-tests, is aimed at this concern. It supplies testing skills for a coding agent. According to its listing, the work happens in four steps: Claude reads the repository, proposes what to test, writes the tests the user approves, and triages failures without weakening the checks. Approval sits between the proposal and the writing, so Priya decides which tests get written. She can install it from the listing page with the "Add to Claude" button.